**Q: Our Claude Tag self-hosted Agent Proxy runs in the cloud. Can it authenticate as itself, and would Anthropic get those credentials?**

On AWS or Google Cloud, yes, it can. The proxy is able to sign requests or get tokens as its own cloud identity.

It doesn't send that identity's credentials to Anthropic, except when they come back in a response to the Claude Tag session. That happens in two ways: a service repeats a token in its response, or a call made with the identity returns credentials. In either case the session has read the value, and what a session reads can reach Anthropic, such as in its transcript.